Standard workflows, as described in Anthropic's November 25, 2025 guide to CLAUDE.md files, are instructions written into CLAUDE.md that tell Claude Code how to proceed for different types of tasks. CLAUDE.md is the project file that becomes part of Claude's system prompt. The guide advises defining these workflows because jumping straight into code changes without planning creates rework: Claude might implement a solution that misses requirements, choose the wrong architectural approach, or make changes that break existing functionality.